A pre-warming request, used as a keep-alive for Claude's 5-minute prompt cache, is a near copy of the previous Messages API request. Two body fields change: `max_tokens` becomes 0, and `stream` is removed if present, since a `max_tokens: 0` request cannot stream. This `jq` filter makes both edits to a saved body:

```bash
jq '.max_tokens = 0 | del(.stream)' last_request.json
```

The prefix must remain identical byte for byte. The headers are sent again too, and if the original carried an `anthropic-beta` header, omitting it causes the beta-gated fields in the replayed body to be rejected.